Code that reads a streamed Claude API response sees a nested sequence: a message opens, a content block opens, text arrives in several chunks, the block closes, the message is reported complete, and information about the message ends. Each step has its own event type. From first to last they are MessageStart, ContentBlockStart, ContentBlockDelta (the one that is repeated), ContentBlockStop, MessageDelta and MessageStop.